A backend developer wants to give a language model the contents of a public documentation page for a library she is learning. When she copies the page by hand, the site's menus come along, the tables lose their shape, and the code samples no longer show which language they are written in.

Page2AI, a plugin listed in the Claude marketplace, is made for this job. It takes the URL of a public web page and converts the page to clean Markdown, a plain-text format with light markup, for use as LLM context, meaning the material a large language model is given to read. According to its listing, the conversion keeps headings, code blocks with language hints, tables and tab panels, and it drops navigation. She supplies the page's address, and the Markdown that comes back holds the structure and samples without the menus.